**Q: I'm new to building MCP servers. Halfway through handling a request, my server sometimes realizes it needs one more detail from the person. Is there an official way to ask them, or do I have to invent something?**

Yes, the Model Context Protocol (MCP) has a feature for this called elicitation. In the 2026-07-28 specification, it is the standardized way for a server to request additional information from a user during an interaction. The request travels through the client, so your server gathers what it needs dynamically while the client keeps control over user interactions and data sharing.

Elicitation requests occur nested inside other MCP server features, which makes interactive workflows possible: the server begins handling a request, asks the user for the missing detail, and continues with the answer.